**We only ever bill a handful of our oldest customers through our service account, because they approved `org:billing_attribution` back in the day. Is there a path to real per-customer tokens for them?**

Yes. In Linked billing, a beta feature of Claude Platform OAuth, `org:billing_attribution` is the deprecated scope, and a customer who approved only that scope has no token of their own. They get their own OAuth tokens by approving your app again with these scopes:

```
billing:attribution offline_access
```

Prepare the app first. On its **Permissions** tab in the Claude Console, turn on `billing:attribution` under **Billing** and turn on **Offline access**. The app also needs a default workspace. Then send each customer through the same approval that they completed when they first linked, using their existing user profile and without unlinking them.